**Credential vaults, Dreams, fast mode and other features Bedrock omits**

Credential vaults are not available in Claude Managed Agents on Amazon Bedrock (beta), and six other features share that status:

- Dreams
- Dynamic workflows
- Fast mode
- GitHub repository resources
- Session outcomes
- Webhook notifications

Other Claude Managed Agents guides describe the Claude API, so a feature that appears in them isn't necessarily present in the version that AWS operates on Bedrock.